A date, a deal code name and the word "Confidential" appear at the top of the letter, and the prospective buyer is its addressee. That is the header layout for an initial process letter, or for IOI (indication of interest) instructions, as set out in Step 2 of process-letter, the sell-side M&A drafting skill in the Investment Banking plugin of Anthropic's GitHub repository anthropics/financial-services.